**A secret tied to one server URL**

Some secrets in Claude Managed Agents (beta) are bound to the URL of a particular MCP server, and that URL is the limit on them. They are never brought into the sandbox, where `bash` and the file tools run. A secret with both properties, a server URL as its limit and no entry into the sandbox, is an MCP credential stored in a vault.